**One vault per session, I assume? My Claude Managed Agents agent declares two MCP servers, and their credentials sit in separate vaults.**

You can attach both. In the Python SDK, `client.beta.sessions.create` (beta namespace) takes `vault_ids`, which is a list. A single vault is written `vault_ids=[vault.id]`, and several are written as more elements:

```python
session = client.beta.sessions.create(
    agent=agent.id,
    environment_id=environment.id,
    async_tools={"type": "enabled"},
    vault_ids=[first_vault.id, second_vault.id],
)
```

A vault holds credentials for MCP server URLs, specifically the URLs that the agent declared in its `mcp_servers` list. Those declarations carry no auth of their own, so the session is where your two vaults get connected to the two servers.